A grant meant for your authorization server names that server's issuer URL as its sole audience. If the issuer is `https://auth.example.com`, the claim passes as that exact string or as a one-item array:

```json
{
  "aud": ["https://auth.example.com"]
}
```

An array with any additional item fails. Beside this `aud` check, Claude Managed Agents workload authorization grants (agent-identity JWTs, in beta and available by request) need a type check, which passes only when the `typ` header is `oauth-wag+jwt`.